**Continuing a conversation saved in Redis (Claude Agent SDK for Python)**

To carry on a session whose transcript was stored in Redis, `query()` needs two things: the store that holds the transcript and the session's ID. The store is an instance of `RedisSessionStore`, the example `SessionStore` adapter that you copy into your project, built on a client with `decode_responses=True`. Both values go into `ClaudeAgentOptions`, as `session_store` and `resume`.

```python
store = RedisSessionStore(
    client=redis.Redis(host="localhost", port=6379, decode_responses=True),
    prefix="transcripts",
)

async for message in query(
    prompt="Continue where we left off",
    options=ClaudeAgentOptions(session_store=store, resume="previous-session-id"),
):
    ...
```